**Q: I started `/code-review ultra 1234 --post`, confirmed, and quit Claude Code to go to lunch. I resumed the conversation afterward, but the PR has no comment. Did I lose it?**

The post never started. In an interactive session, Claude Code begins posting ultrareview's findings at the moment they arrive, and it keeps your posting choice only in that session. If the session ends before the review finishes, Claude Code posts nothing, and resuming the conversation later doesn't change that.

Next time, leave the session open until the review completes. You can keep using it meanwhile, since the review continues in the background. Ultrareview is Claude Code's research preview cloud code review, and posting to a `github.com` pull request requires v2.1.227 or later.